The `claude-code/` directory of the GitHub repository anthropics/claude-code-playground is titled "Claude Code setups". It shows how people on the Anthropic DevRel team actually configure Claude Code, and each of its subdirectories holds one kind of setup. The directory's README states the status of the material in one sentence: "These are personal setups shared as-is, not recommendations." The repository as a whole is not an official Anthropic product.